A consultant named Rafael uses Claude Code through Amazon Bedrock. After an update, he finds that the address from his git setup is refused when it would be used to identify a client, and he wants to know what changed and whether he can turn it off.

The cause is Claude Code's account email check, which version 2.1.334 improved in two ways. The check now also refuses the user's git email as a client's identity. It also runs when Claude Code is used with an API key, with Bedrock or with Google Cloud's Agent Platform, which is why Rafael meets it in his Bedrock sessions.

To stop the check, he disables the Privacy plugin.